**Checklist for the form that starts "add Sign in with Claude" for a logged-in user?**

In the Sign in with Claude beta, Step 1 (the redirect that starts the sign-in) begins from a `POST` form here, not a plain link.

- Cover the form with cross-site request forgery (CSRF) protection, using a token tied to the session.
- Show the account's verified email address so the user sees which account it is.
- Stop other sites from showing the form in a frame.
- Include the account's ID, and continue only if it matches the account logged in to this browser's session.
- Store the session's account ID on your server with `state`, `nonce` and the code verifier.